# Questions from a week of using Claude Code

**"My response stopped with `API Error: Output blocked by content filtering policy`. Is a flag wrong?"**

The message isn't about flags. The API supplies that text when its output content filter stops the response Claude was generating. Try different wording for your last message or another approach to the task. Pressing Esc twice or running `/rewind` takes you back to a checkpoint before the turn that was blocked.

**"Can a slash command give me a command-line error?"**

It can. Besides the `claude` command line and its subcommands, these errors come from a command name submitted at the prompt, from `/tui` because it relaunches the CLI, and from commands like `/security-review` that run shell commands to gather context before their prompt runs.

**"I passed subagent definitions with `--agents` and nothing happened, not even an error."**

Look for safe mode. If the command includes `--safe-mode`, or your environment sets `CLAUDE_CODE_SAFE_MODE`, Claude Code disregards `--agents` completely.

**"Why does `claude --agents ./agents.json` refuse to start?"**

That is an interactive launch, and the value was read as a file path. The message is `Error: --agents takes a JSON object, or a file path only with --print (-p)`. Supply the definitions as inline JSON, or add `-p` so they are read from the file.

**"I have a standard subagent prompt file and a few lines for today's run. Can I pass both flags?"**

No. Using `--append-subagent-system-prompt` and `--append-subagent-system-prompt-file` in one invocation makes `claude` exit with code 1 before the session starts:

```text
Error: Cannot use both --append-subagent-system-prompt and --append-subagent-system-prompt-file. Please use only one.
```

Add today's lines to the file first, then launch with the file flag alone.